`client.organization.workspaces.members` in the Anthropic Python SDK has three methods for a single member at /v1/organizations/workspaces/{workspace_id}/members/{user_id}. `retrieve(user_id, *, workspace_id)` sends GET and `update(user_id, *, workspace_id, **params)` sends POST, and both return a `WorkspaceMember`. `remove(user_id, *, workspace_id)` sends DELETE and returns a `MemberRemoveResponse`. All three require `workspace_id` as a keyword argument. Here `client` is the SDK client.

```python
member = client.organization.workspaces.members.retrieve(user_id, workspace_id=workspace_id)
result = client.organization.workspaces.members.remove(user_id, workspace_id=workspace_id)
```